**Q: New to this. Can Claude only tweak outreach sequences I already made in Reply.io, or can it set up a brand-new one?**

It can build a new one. With Reply.io MCP for Claude, the plugin that connects a Reply.io account to Claude, you can build sequences from scratch. That covers creating the sequence itself and then adding steps to it, which can be email steps or LinkedIn steps. You can also add A/B variants, set the schedule, and set the sending accounts the sequence uses. All of this is done through Claude, without opening the Reply.io dashboard.